**Q: I asked Claude Sonnet 5.6 to refactor a module and forwarded its time estimate to my two contractors as their deadline. They laughed. What went wrong?**

A: The estimate probably wasn't about your contractors. When you give Claude Sonnet 5.6 a task, its time estimates usually assume that the model does the work itself. If you need a timeline, ask for one and state who will do the work:

```text
Give me a timeline for this refactor. Two human contractors will do the work.
```

This is one case of a wider migration step. Instructions written for another model can work differently on Claude Sonnet 5.6, so review your existing prompts when you switch instead of carrying them over unchecked.